**A 400 error from the thinking setting after a Claude model switch**

A conversation moved to a Claude model with preserved thinking, such as Claude Opus 5.5 or Claude Haiku 5.5, fails with a 400 error if the request still carries this setting:

```text
thinking: {"type": "enabled"}
```

Two fixes work on these models: change the type to `"adaptive"`, or drop the `thinking` field, which results in adaptive thinking as well. The types `"between_tools"` and `"disabled"` call for a check before switching; compare them with the thinking types that the destination model supports.